**Two Armstrongs who must stay apart**

An editor building a twentieth-century trivia database notices that her deduplication step has produced a single "Armstrong" who both walked on the Moon and played jazz trumpet. Her pipeline sends Claude only a bare list of names to merge.

The entity resolution step in the Claude Cookbook knowledge graph guide sends a description with each name. During extraction, Claude writes a one-sentence description of every entity, grounded in its document. When names are later clustered into real-world entities, those descriptions serve as disambiguation context. "Armstrong — first person to walk on the Moon" and "Armstrong — jazz trumpeter" share a name but should not merge.

In Python, the guide formats each entry as a name and description, where `unique` maps names to descriptions:

```python
entity_list = "\n".join(f"- {name}: {desc}" for name, desc in unique.items())
```

The prompt then tells Claude to use the descriptions to avoid merging entities that merely share a name.